A Java help desk product has a diagnostics screen that reports whether a Claude API key is configured. It reads the key from the backend into a `String` and tests for `null`. On Java SDK v3, that assignment no longer fits the return type.

In v3, `apiKey()` and `authToken()` on `AnthropicBackend` return `Optional<String>`. In v2 each gave back a `String` that was `null` when that kind of credential was absent.

```java
// v2
String apiKey = backend.apiKey();
if (apiKey != null) {}

// v3
Optional<String> apiKey = backend.apiKey();
if (apiKey.isPresent()) {}
```

Other getters keep their names and now return an `Optional` as well:

- `BedrockBackend`: `apiKey()` and `awsCredentialsProvider()`
- `McpResourceFile`: `filename()` and `mimeType()`
- `CredentialSource`: `detail()`
- `HttpRequest`: `body()`

Each of these returned the bare value or `null` in v2, so null checks on them become `isPresent()` calls.